**When Anthropic may keep prompt text from a cached request**

Prompt text and Claude's replies go unstored by Anthropic when a request uses prompt caching, apart from specific circumstances. A model may carry data retention requirements of its own, or retention may be needed for legal compliance or for combating misuse. The choice of caching method changes none of this, since the automatic and the explicit form on the Claude API both have the same status: ZDR (zero data retention) eligible.